# After the alert: where each item goes next

A compliance manager at an insurer sees a new final rule and a proposed rule in this morning's update. He wants to know whether he must copy them into other trackers himself.

The reg-feed-watcher skill in the regulatory-legal plugin of Anthropic's claude-for-legal repository defines three handoffs:

- **policy-diff:** for any item in the "always material" tier with a likely policy impact, Claude offers to run the diff, which compares the regulation with his policies. It is an offer, so he decides.
- **gap-surfacer:** when a diff finds a gap, that gap is tracked.
- **comment-tracker:** any NPRM (a proposed rule) classified above "skip" has its comment deadline logged automatically, provided comment tracking is enabled.

If his proposed rule ranked above "skip" and tracking is on, its deadline is already recorded without any step from him.